The MCP connector's image beta passes charts and screenshots from Model Context Protocol (MCP) tools to Claude and includes them in the Messages API response, unless the API leaves an image out. It is turned on by sending one MCP beta header and no other `mcp-client` header:

```
anthropic-beta: mcp-client-2026-11-21
```

Each image reaches Claude before the developer's code can inspect it, and it may contain text meant to steer Claude. For that reason, connect only servers that are trusted.